A disk failure wipes the folder that holds state for a property management firm's Claude Enterprise MCP tunnel, which runs on Docker Compose. All of `data/` is gone, but the developer of the maintenance-request app has a current backup of it.

With a current backup, recovery takes three steps in order:

1. Restore `data/` with the same owner and mode that it had before.
2. Update the server certificate, because the restored one can be expired. If he supplies his own server certificate, he copies in the current one. Otherwise, an added host copies the certificate from the first host, and the first host runs the renewal command from the deployment directory.
3. Create both containers again.

The renewal command for the first host is:

```bash
docker compose run --rm -T setup renew-cert --output=dir:/data --renew-before=720h
```

This path depends on the backup being current. Without one, `data/` is rebuilt through a different procedure.